**`cwc-pptx-render`**

`cwc-pptx-render` is the Docker render image of the Eval-Driven Agent Development workshop in anthropics/cwc-workshops. It is LibreOffice in a container, and the workshop's grader uses it. The image is built with this command:

```bash
docker build -t cwc-pptx-render .
```

The workshop's CLAUDE.md file of instructions for Claude says to kick off this build as soon as possible, in a subagent, so that the image is pre-built.